Aleph's tool list in the Claude Marketplace contains a group of dashboard deletion tools. Aleph is a plugin that connects Claude to live finance data, and the tools in this group are:

```
delete_dashboard
delete_dashboard_custom_data_connect
delete_dashboard_page
delete_dashboard_section
delete_dashboard_theme
```

One name refers to the dashboard itself, while the other four add a suffix: custom data connect, page, section and theme.